**Longer reasoning, more often: which setting produces it?**

On a model using adaptive thinking, such as Claude Sonnet 5.5, Claude chooses for itself whether a request merits reasoning. A developer who sees too little of it can shift that tendency upward, so that thinking starts more readily and runs longer. Moving the other way, easy problems may be answered with no thinking at all. Both how frequently and how deeply Claude thinks in this mode respond to the Claude API's `effort` level.